**Docker Compose, private registry, MCP tunnel images: where do the addresses go?**

*I've copied the Claude Enterprise MCP tunnel stack images into our registry. Which setting makes Compose use them?*

Set two variables in the `.env` file of the Docker Compose deployment: `PROXY_IMAGE` and `TUNNEL_CLIENT_IMAGE`. Give each one the address of the matching copy in your private registry.

That edit is the last of three steps. It assumes that you verified the release at the public addresses and then copied it by digest with a digest-preserving tool such as `crane copy`. If the tunnel stack is already running when you edit `.env`, apply the change afterward.